**Trigger for the linking email**

The linking email in Linked billing (Claude Platform OAuth, beta) depends on what the app's back end does after approval. Exchanging the code sends it. Never exchanging the code means no email, even though the customer approved. A repeat approval by a customer who is still linked sends none either. Because Anthropic doesn't guarantee its emails, the app shouldn't treat this one as its way of telling customers that they're linked.